A developer of an interactive fiction game wrapped every Claude call in a loop that sleeps thirty seconds whenever a "too many requests" status appears. Players now wait half a minute for the next scene.

The game uses fast mode (`speed="fast"`) on Claude Opus 5.5 through the Python SDK, and the loop duplicates built-in behavior. By default, the Anthropic SDKs retry fast mode `429` errors automatically, up to two times. Before each retry, the SDK waits for the delay that the `retry-after` response header gives. That delay is typically short, since fast mode rate limits replenish tokens continuously, and requests succeed once capacity is available. The developer can drop the fixed sleep and let the SDK follow the header. If two retries aren't the right number for the game, `max_retries` changes it.